**I was told Claude Desktop's Code sessions use their own SSH library and ignore our `ssh_config` and Kerberos setup. We're a third-party deployment on Macs and Linux machines. Right?**

That was changed. In third-party (3P) deployments, Claude Desktop v2.110.0 (2026-09-15) made SSH connections in Code sessions on macOS and Linux run through the device's OpenSSH `ssh` program by default. As a result, your organization's own SSH setup applies, for example Kerberos sign-in and `ssh_config` options. If you want to keep the app's built-in SSH library, set `sshTransport`, a beta setting, to `builtin`:

```json
{ "sshTransport": "builtin" }
```